Dana administers the Claude account for a logistics company on a Team plan. An engineer writes to her: he wants one of Claude's tasks to run on his laptop, where the device emulator lives, and he asks whether anything has to change on the company side first.

One organization-level requirement applies. In Projects in Claude Code (public beta), each task runs as a thread, and a thread that runs on someone's own computer does so as a Remote Control session. On Team and Enterprise plans, Remote Control must be on for the organization, and the person who turns it on is an Owner.

If Dana holds the Owner role, she turns Remote Control on herself; if not, she passes the request to an Owner. After that, the engineer connects his folder from the Claude desktop app or with `claude remote-control`, using Claude Code v2.1.302 or later.